Imagine a platform runs its Enterprise Frontier Safeguards (EFS) match for a company it has a direct agreement with, and the match finds nothing. The company is served as a customer without EFS for now, and stays that way until Anthropic gives its approval. For a customer who is missing from the EFS eligibility list, the platform's next action is to ask its Anthropic account team.